**Q: I assumed the compliance feed only covers logins. Are sign-outs in there too, including "sign out everywhere"?**

Sign-outs are covered. The Claude Compliance API endpoint `GET /v1/compliance/activities` returns a `UserLoggedOut` object, with the `type` value `user_logged_out`, when a user signs out. The same activity type is used whether the user left one session or all sessions. The object carries only the common fields: `type`, `actor`, `id`, `created_at`, `organization_id` and `organization_uuid`. Some sign-out activities apply to several organizations, and the feed then records a copy for each one. A key restricted to one organization returns that organization's copies, while a key for the parent organization never returns copies.